Two developers at a travel startup want opposite things. Farah wants to approve each command and file change on the payments code. Luis is prototyping a landing page and would rather not be interrupted at each step.

Claude Code's permission modes serve both of them, because these modes let each person choose how hands-on to be. Farah has Claude Code ask her before it runs commands or makes changes. Luis runs Claude Code in auto mode, where a background safety check screens most actions instead of prompting him. That check covers most actions, not all of them. Either way the developer is the one who controls Claude Code's permissions, whether the preference is Farah's hands-on approach or Luis's hands-off one.